**Live or VOD: comparing the two encoding skills in the Bitmovin plugin for Claude**

The Bitmovin plugin in the Claude plugin marketplace splits encoding work between two skills. Each one guides a user through creating an encoding and then starting it. They differ in the kind of encoding and in the ready-made options on offer.

| | `bitmovin-encoding-live` | `bitmovin-encoding-vod` |
|---|---|---|
| Kind of encoding | Bitmovin live encoding | Bitmovin VOD (video on demand) encoding |
| Named options | RTMP, redundant RTMP, SRT | H.264 per-title, H.264 fixed ladder, AV1 per-title for UGC, H.264 hardware-accelerated sports clips |
| Custom route | A custom-built template assembled from the user's free-text use case | A custom-built template |

Three named options come with the live skill, and two of them are RTMP variants: plain and redundant. SRT is the third. The VOD skill names four options. H.264 appears in three of them (per-title, fixed ladder, and hardware-accelerated sports clips), while AV1 appears once, as per-title encoding for UGC, meaning user-generated content.

Both skills also provide a custom-built template alongside their named options.

A broader question about encoding or transcoding is also within the scope of `bitmovin`, the plugin's hub skill for Bitmovin video infrastructure. That skill is intended for use whenever a user brings up Bitmovin or asks about subjects including playback, streaming, player integration and video analytics.